**Retrying a Redshift statement without running it twice**

Eight hours is the window in which a repeated submission to the Amazon Redshift Data API is treated as the same request. Within that period, a retry of `ExecuteStatement` that carries an unchanged idempotency key gets back the `Id` of the first submission, and the SQL does not execute a second time. The key may be between 1 and 64 characters. It travels in the field `ClientToken`, as noted in the action reference of the redshift plugin in Anthropic's claude-tag-plugins repository.

```json
"ClientToken": "c2f0...-idempotency-uuid"
```